**Defaults of the MCP Inspector Docker image**

The MCP Inspector image, `ghcr.io/modelcontextprotocol/inspector`, packages the tool for examining Model Context Protocol (MCP) servers with these defaults:

- Mode: `--web`, the browser interface.
- Bind address inside the container: `0.0.0.0:6274`.
- Browser auto-open: off.
- User: `node`, a non-root account with uid `1000`.

The `node` user has no ability to modify the installed Inspector package.